**Q: I've done CMEK on Claude Platform before, where the key had to carry our Anthropic organization ID. Now I'm setting it up for Claude Platform on AWS. Same deal?**

This product uses a different identifier. For customer-managed encryption keys (CMEK) on Claude Platform on AWS, the key policy names your AWS account, and that takes the place of the Anthropic organization ID.

Your memory of Claude Platform is right: there, and on Claude Enterprise, the organization ID ties the key to your organization through a key policy condition, a label, or a tag, depending on the key management service. If you're adapting a policy from that earlier setup, this is a part to change for Claude Platform on AWS.